Letting a person locate an open pantry close by, set up a profile a single time, book a visit where the pantry participates, and show up already checked in was the aim of an app from Mid-Ohio Food Collective. Claude was used for two parts of it: the flows that people seeking food interact with, and the APIs supplying them. That product is the FreshTrak mobile app, which had not yet been released when Anthropic's case study of the food bank gave its launch as "this fall."